**Getting a non-interactive answer from Claude Code in text or JSON**

A shell script that calls Claude Code needs a printed response instead of an interactive session. Print mode provides that, and it is switched on with `-p`, the short form of `--print`. When the calling program expects a particular format, the choices are `text`, `json`, or `stream-json`, and the flag that selects among them for print mode is `--output-format`:

```bash
claude -p "query" --output-format json
```